A bird-survey app feeds thousands of volunteer sighting notes to a Claude Managed Agents (beta) agent. Its developer allocates exactly 1,000 result slots per job and adds an assertion that the helper count never exceeds that figure.

That assertion can fail. The job is a dynamic workflow run, which the agent starts for work with many pieces, and the helpers are the run's threads. The server limits a run to 1,000 threads over its whole life, and client code can't configure that. A run that goes over the server's limit ends with `result.error.type: "thread_limit_error"`. The number of a run's threads might still pass 1,000, however, so the figure is not a hard ceiling.

The app should store threads in a structure that can grow, and detect the limit by checking for `thread_limit_error` when `workflow_run.status_ended` arrives, not by comparing a counter with 1,000.